`/ultrareview` in Claude Code 2.1.285 handles partial clones, meaning git clones made with `--filter`, according to the git version on macOS and Linux. With git 2.31 or newer, it sends the partial clone as a working-tree snapshot, instead of falling back or refusing when git's version looked too old. With older git versions, a partial clone that is missing some of its working tree's files is refused rather than fetched. A clone made without `--filter` uploads.